**Q: The advisor is the smarter model, so if it disagrees with data my agent already pulled, the agent should just switch. Correct?**

Anthropic's suggested advice-handling block for Claude's advisor tool (beta) says not to switch silently. When the executor model has retrieved data pointing one way and the advisor model points another, the executor makes one more advisor call that puts the conflict on the table:

```text
I found X, you suggest Y, which constraint breaks the tie?
```

Two reasons support the extra call. The advisor did see the evidence, but it may have given it too little weight. A reconcile call also costs less than committing to the wrong branch. Suppose the logs the executor read implicate one module and the advice targets another: the executor raises the mismatch before editing either.